Safety Cases go to the organization's own team, instead of Anthropic's team, in a workspace configured with Enterprise Frontier Safeguards (EFS). EFS is the offering that lets an organization bring its own storage and do its own review. The arrangement has a gap: requests sent through the Batch API can't be reviewed by the organization's team in workspaces that use EFS.